`AUTHRET_UNKNOWN` (5) is the Zoom Windows Meeting SDK's authentication code for an unknown error, and the Zoom plugin's troubleshooting guide says to check the logs. `AUTHRET_SERVICE_BUSY` (6) calls for retrying later. `AUTHRET_NONE` (7) is the initial status and has no solution listed. For `AUTHRET_NETWORKISSUE` (9), the things to check are the firewall and proxy. `AUTHRET_CLIENT_INCOMPATIBLE` (10) means that the account does not support this SDK version, and the solution is to update the SDK.